**Q: Once `modelPricing` is deployed, which numbers in Claude Code change? Just the usage screen?**

More than that. `modelPricing` is the managed setting (v2.1.242 or later) that reports spend at your organization's contracted rates instead of list price, and Claude Code applies those rates in five places:

- the `/usage` command
- the status line
- the Agent SDK's `total_cost_usd`
- the `--max-budget-usd` limit
- the OpenTelemetry cost metric and events

The fourth item matters because it is a limit rather than a display: spend counted toward `--max-budget-usd` is computed at your rates too. Dashboards built on the OpenTelemetry cost data likewise receive the contracted figures.